# Pre-flight checklist for linking a Google Cloud project to Anthropic

Use this list before you make a Google Cloud project a linked cloud account, meaning a project that you've proved you administer so that your Anthropic organization's programs can apply there.

**Confirm the reason.** Wanting an Anthropic program to apply on Google Cloud is one. Sending user profile IDs from Claude Models on Google Cloud (Google managed) is another, and the project is what you link for that platform. The same reason holds for Amazon Bedrock, where you link the AWS account.

**Confirm the program's status.** Linking grants no approval. Each program needs its own approval for your organization, and it works only on platforms that offer it. Programs you already hold can apply as soon as the project is linked, so skip projects that shouldn't have them.

**Check data retention.** Contact your Anthropic account team first if the project already has zero data retention (ZDR) or a data retention exemption, or if you offer end customers ZDR.

**Line up a project admin.** The sequence is to identify the project in the Verification Portal, grant verification access, and verify. Only someone who administers the project can run the setup. The grant gives Anthropic read access, which isn't the same on every cloud and can be removed afterward.

**Note which platforms are in place.** A single project link reaches both Claude Models on Google Cloud (Anthropic managed) and Claude Models on Google Cloud (Google managed), inside that project. If you add the Anthropic managed form later, click **Refresh** on the project's entry under **Linked accounts**. That verifies the project a second time and links the new Claude Platform organization to yours. You can't reverse that link on your own, so check for reasons to wait beforehand.